It's Friday evening, and the developer of a beekeeping-log assistant is keeping a browser tab open over the weekend, afraid that closing it will invalidate the TXT record he just added. He is moving the homepage of a live Linked billing app (Claude Platform OAuth, beta), and the new domain still reads **Not proven**.

He can close the dialog box. That status means that the DNS change hasn't taken effect, which can take up to 48 hours. A record works for 30 days, counted from when the Claude Console first displays it, and the Console hands out the same record until it expires. On Monday he makes the same edit again; someone who was publishing would publish again instead. If **Check** ever says that the record has expired, he clicks **Get a new record** and adds that one.